Lesson plans based on real curriculum need both state standards and instructional materials. Anthropic describes Claude taking the standards from Learning Commons and using materials from OpenSciEd and Illustrative Mathematics. A US K-12 teacher can start a plan from scratch, or revise files already sitting on the desktop with Cowork. This lesson-planning workflow is part of Claude for Teachers.